Developers at a game studio can sign in, but their group membership doesn't seem to reach the gateway. Tobias, who manages the studio's identity provider, suspects that the groups arrive under a different name than the one he configured, and he has been guessing at names one restart at a time.

Claude apps gateway can show him what arrives. He sets this in the gateway's environment:

```bash
CLAUDE_GATEWAY_LOG_LEVEL=debug
```

At `debug`, each sign-in and refresh logs the names of the claims in the id_token, which are the fields, such as `email` and `groups`, that the identity provider returns. When `userinfo_fallback` supplied claims from the userinfo endpoint, their names appear too. The values are never part of these lines, so Tobias can compare the names against his `email_claim` and `groups_claim` settings without logging personally identifiable information (PII).